Activity on Anthropic's continuous integration (CI) system had both a higher floor and a bursty pattern, according to Sachin Malhotra's September 14, 2026 article on scaling test impact analysis. The floor, meaning the minimum level of activity, was raised because agents push code overnight and on weekends. The bursts remained because human engineers still drove and approved a significant amount of the pull requests.